Claude Platform on AWS, Amazon Bedrock and Amazon Bedrock (bedrock-runtime) all give Claude image input for every model, under different rules. On the two Bedrock offerings, the Messages API takes base64 image sources only and caps each image at 5 MB, base64-encoded. Claude Platform on AWS is not subject to the base64-only restriction.